To track influencer reach, views, clicks, and conversions against quarterly goals, Zapier has a live dashboard on GitHub Pages that updates daily. The development was divided between a marketer and Claude. The marketer checked each output, asked for changes, and approved every iteration before it was deployed, while Claude designed the charts, generated the JavaScript and HTML, made layout decisions, and debugged. Senior Manager of Influencer Marketing Matt Brown, who gave this account, built the dashboard in Claude Cowork.